**The noise in our Claude API eval is smaller than the gap between baseline and ceiling, so we're cleared to optimize, correct?**

You have made only one of two comparisons. Lay out three numbers together: the noise floor, the headroom (ceiling minus baseline), and the smallest improvement you would actually ship on. The noise floor must not exceed either of the other two. Say it is ±14 points, headroom is 30 points, and a 5-point gain would justify a release. Headroom is fine, yet a 5-point effect is buried in the noise, so the eval cannot resolve it. When that happens, state it plainly with the numbers before paying for more rounds, then consider more repetitions per case, more cases, or a pairwise or continuous metric.